**Why OAuth stops working in a Rivet API-only setup**

A developer who runs a Zoom Rivet app in API-only mode, with the receiver switched off, may still expect OAuth to work and find that it does not. The cause is that OAuth flow behavior is disabled along with the receiver. The option responsible is:

```
disableReceiver: true
```

This diagnosis comes from "Rivet Common Issues", the troubleshooting guide in the `rivet-sdk` skill of the Zoom plugin for Claude, which names the problem "API-only mode confusion".